Upload records in the Claude Compliance API activity feed (`GET /v1/compliance/activities`) identify a file by ID and not by name. Each one has a tagged file ID such as "claude_file_01HX..." in `claude_file_id`, and an integration that wants the name resolves it via the Compliance API, since the deprecated `filename` field is not filled in anymore. For a file uploaded to a project, the optional `claude_project_id` names that project. These records use the type `claude_file_uploaded`.